**Actions that should be identical on every run in Claude Code**

Suppose you want code linted or formatted after each edit, a command like `rm -rf /` rejected, activity logged, or a Slack message posted once a session finishes. None of these calls for reasoning, and each should behave identically whenever it comes up. In Claude Code, tasks with those two traits belong in a hook, which fires at a lifecycle event without waiting for Claude to choose it.